**Reading the reply after inviting a user**

A 200 status after posting an organization invite to the Claude API means the call succeeded, and the body describes the new invite. It identifies the invite with `id` and `type`, the invited person with `email`, `role` and `rbac_group_ids`, and the sender with `created_by`. Timing comes in `invited_at`, `expires_at` and `accepted_at`, and the invite's state is in `status`. These ten fields make up the `OrganizationInvite` object returned by the Create Invite endpoint, POST `/v1/organizations/invites`.